**Calling Claude through Converse or in AWS GovCloud: can a refused turn be resumed on another model?**

An application that calls Claude with Converse on Amazon Bedrock (bedrock-runtime) cannot use a resumption token to hand a refused turn to another model, because that option works only through InvokeModel. AWS GovCloud is also excluded, for both Amazon Bedrock and bedrock-runtime. Beyond Bedrock, beta access exists on the Claude API, Claude Platform on AWS, Microsoft Foundry, and both the Anthropic managed and Google managed versions of Claude Models on Google Cloud. The feature with this availability is refusal handling in Resumable Messages (beta header `resumption-2026-10-08`).